**We route the easy prompts to a model that has no data retention requirement. Those calls skip EFS even though they share the workspace, right?**

They don't skip it. On Claude Platform, Enterprise Frontier Safeguards (EFS), the beta Zero Data Retention offering in which Sealed Safety Data is written to storage you own, makes no exception based on a model's retention requirement. After EFS has taken effect for a workspace, a request to a model that doesn't require data retention is covered in the same way as a request to any other model there. If you want your easy-prompt route outside EFS, changing the model won't do it. Send those calls through a separate workspace, using that workspace's Developer API key or workspace ID.